The `default` segment in a Claude Managed Agents trace link stands for the Default workspace. If the API key belongs to another workspace, that workspace's ID has to take its place. The final segment of the link is the session's ID, so TypeScript code can print the address right after `client.beta.sessions.create` returns `session`:

```typescript
console.log(`Trace: https://platform.claude.com/workspaces/default/agents/sessions/${session.id}`);
```